A ski resort's operations lead wants to clear out an old certificate entry at noon and assumes running servers will carry on until the nightly restart. The developer of the lift-status assistant is asked to confirm that plan.

The assumption is wrong for a Claude Enterprise MCP tunnel. Once a certificate authority (CA) is revoked, requests fail immediately on every install that still uses that CA. They keep failing until an Owner (Owner or Primary Owner) adds the CA again or the CA is replaced.

When the cleanup follows a corrected tunnel domain or ID, the developer should first print the CA fingerprints of the corrected install and of the wrong tunnel's installs, stopped ones included. A CA is revoked only on the wrong tunnel, and it stays if another install there prints the same fingerprint. Research preview tunnels need release 3.0.0 or later for this procedure.